**How can I tell when a plugin has files I haven't fetched yet?**

*I keep local copies of our Claude Enterprise plugins and want to use as few requests as I can.*

Watch two fields on each plugin: `served_version_id` and `latest_version_id`. When either holds an ID that is new to you, list the plugin's versions with the Plugins API and download only the ones you lack. In the Python SDK:

```python
versions = client.organization.plugins.versions.list(
    "plugin_01Hq3vX8kZcN2mB7pR4tY9wL", limit=50
)
for version in versions:
    print(f"{version.id}: {version.manifest_version}")
```

Fetch each version once. A version's files never change, so a second download brings nothing new, and every download counts toward the limit on read requests. Listing and downloading both use an Enterprise Admin API key with the `read:plugins` scope.